**Development Environment heading in Anthropic's sample CLAUDE.md**

"Development Environment" is the first heading in the sample project-level CLAUDE.md, a Markdown file of project instructions, in Anthropic's guide "Scaling agentic coding across your organization". Its three bullets record the runtime version with its version manager, the command for first-time setup, and a rule about where database migration files belong. The values apply to the guide's sample project, Project Feline:

```markdown
## Development Environment
- Use Node.js 18+ with nvm for version management
- Run `npm run setup` for initial environment configuration
- All database changes require migration files in `/migrations`
```